Kofi has an idea for a tool that drafts grant applications for community nonprofits. Before committing, he wants to connect to a model, try three approaches and measure which one works, without waiting weeks for funding to run the experiments.

Claude Startups, Anthropic's program for founders building on Claude, gives members a one-time API credit of $1,000. Anthropic's October 6, 2026 announcement says the credit is available as soon as a company is approved, so that founders can start right away. It names the intended uses: wiring up the API, testing a few ideas, and running early evals, meaning tests of how well the product performs. The credit is granted once, and it is subject to Anthropic's Supplemental Credit Terms.